**Worked example: a long system prompt with adaptive thinking in Rust**

A developer is building a question-answering tool on the Claude API with the beta Rust SDK. Every request to `claude-opus-5-6` repeats one long system prompt, and she wants adaptive extended thinking on each question. Since optional fields on `MessageCreateParams` have setters of the same name, caching, thinking and effort can be chained onto one set of params.

```rust
use anthropic::Client;
use anthropic::types::messages::{
    CacheControl, EffortLevel, MessageCreateParams, MessageParam, OutputConfig,
    TextBlockParam, ThinkingConfigAdaptive, ThinkingDisplayMode,
};

let client = Client::from_env()?;
let system = TextBlockParam::new(long_system_prompt).cache_control(CacheControl::ephemeral());

let params = MessageCreateParams::new(
    "claude-opus-5-6",
    [MessageParam::user("What is the capital of France?")],
    16000,
)
.system([system])
.thinking(ThinkingConfigAdaptive::new().display(ThinkingDisplayMode::Summarized))
.output_config(OutputConfig::new().effort(EffortLevel::High));

let message = client.messages().create(params).await?;
println!("Read from cache: {:?}", message.usage.cache_read_input_tokens);
```

The system prompt becomes a `TextBlockParam` so that it can carry the cache marker `CacheControl::ephemeral()`, and it goes to `.system()` as a one-element array. Next, `.thinking()` receives an adaptive configuration whose display mode is `Summarized`. High effort is requested separately, by way of an `OutputConfig` passed to `.output_config()`.

To see whether the prompt cache is being used, she prints `message.usage.cache_read_input_tokens`, the number of tokens read from it.

Two variations remain open to her. If she wants the cache entry to have a TTL (time to live) of one hour, the value to pass as cache control is `CacheControlEphemeral::new().ttl(CacheControlEphemeralTtl::OneHour)`. If she prefers marking the whole request instead of one block, `params.cache_control(CacheControl::ephemeral())` caches as far as the last cacheable block.